Full, 100% logo coverage on a funding digest slide comes from a fallback that needs only the company's name. When the `simple-icons` package has no icon, S&P Global's funding-digest skill takes the first character, uppercases it, and places it in bold white text on a gray `BDBDBD` circle suited to the monochrome palette. The `sharp` library writes the 128×128 SVG out as a PNG:

```javascript
const initial = companyName.charAt(0).toUpperCase();
```

```javascript
await sharp(Buffer.from(svg)).png().toFile(outputPath);
```

This Tier 2 step, in the anthropics/financial-services repository, is the function `generateInitialLogo`.